**How to import memory into Claude from another AI provider**

Anthropic describes a memory import feature for Claude on a page at claude.com/import-memory, titled "Switch to Claude without starting over." The feature takes the preferences and context that a person has built up with other AI providers and brings them into Claude. According to Anthropic, one copy-paste is enough for Claude to update its memory and pick up where the user left off.

The procedure has two steps.

1. **Collect the context.** Copy the prompt that Anthropic provides and paste it into a chat with any AI provider. The user does not have to compose this request. Anthropic wrote the prompt specifically to help people get all of their context in one chat.
2. **Hand the context to Claude.** Copy the results from that chat and paste them into Claude's memory settings. Claude then updates its memory, and Anthropic lists no further step.

The two pastes go to different places. The provided prompt goes to the other provider's chat, and the results go to the memory settings in Claude.

On timing, Anthropic leaves the choice to the user. The page says that people can try Claude on the free plan, import their memory when they are ready, and see for themselves.